The name `example-mcp` appears twice in the example Managed Agents agent on Amazon Bedrock: as a server's `name` in `mcp_servers`, and as the `mcp_server_name` of an `mcp_toolset` entry, where MCP stands for Model Context Protocol. That entry sits next to one of type `agent_toolset_20260401`. Both carry an empty `configs` array and the same defaults:

```json
"default_config": {
  "enabled": true,
  "permission_policy": {"type": "always_ask"}
}
```

The beta Get Agent (Amazon Bedrock) endpoint of the Claude API returns the two toolset entries in the `tools` array.